Conference organizers paste speaker emails into a scheduling tool, which needs each talk back as YAML. The tool's author used to seed Claude's reply with the first YAML key. Her new model, Claude Opus 5.6, rejects that seed, because Claude 4.6 and later models and Claude Mythos Preview answer a prefilled last assistant turn with a 400 error.

The first thing to try on the Claude API is a plain request for the structure:

```text
Return only YAML with these keys: speaker, talk_title, duration_minutes, equipment.
```

Newer models such as Claude Opus 5.6 can reliably match complex schemas when told to, and the approach works especially well when the application retries. So she parses each reply and sends the request again if it doesn't fit. Structured outputs, the feature built to make responses follow a given schema, is also available for this migration.